One translation-workflow product calls three models: Claude Sonnet 5.5, Claude Sonnet 5 and Claude Sonnet 4.6. None of its requests says how hard the model should work, and the developer wonders what level each has been using.

With no `output_config.effort` value, the Messages API applies the model's default effort level, which governs token spending. Here all three land on `high`. That is the default for Claude Sonnet 5.5 on the Claude API, for Claude Sonnet 5 on the Claude API and in Claude Code, and for Claude Sonnet 4.6.

Claude Sonnet 4.6 needs attention, because its recommended level is `medium`, not its default. Setting effort explicitly avoids unexpected latency. In Python:

```python
client = anthropic.Anthropic()

response = client.messages.create(
    model="claude-sonnet-4-6",
    max_tokens=4096,
    messages=[{"role": "user", "content": "Translate this label into French: Keep dry."}],
    output_config={"effort": "medium"},
)
```